`share_status` gives a skill's share status in the Claude API's Get Skill Usage response (Claude Enterprise plan, `read:analytics` scope). It applies to claude.ai only and takes one of three values: `private`, `organization` or `public`. Skills used only in Claude Code or Office get null, since those have no per-skill share-status concept. Null also appears when share-status reporting is not yet available for the organization. A request can filter on it with `filter[]=share_status:{value}`:

```
GET /v1/organizations/analytics/skills?filter[]=share_status:organization
```